The `/install-github-app` command is the easiest way to set up Claude Code Action, according to the project's README. The user opens `claude` in the terminal and runs:

```
/install-github-app
```

Claude Code then guides the user through setting up the GitHub app and the required secrets. Two conditions apply. Installing the app and adding secrets requires repository admin status, and this quickstart method is only available to direct Anthropic API users.